**Side by side, how do the GCP and AWS secret settings for cma-server differ?**

A self-hosted Claude Managed Agents server names a project for Google Cloud Secret Manager and a region for AWS Secrets Manager. Both blocks go in the server's settings file and carry a `prefix`, the name range reserved for vault credential secrets.

Google Cloud:

```yaml
secret_store:
  type: gcp_secret_manager
  project: my-project
  prefix: cma-server-prod--
```

AWS:

```yaml
secret_store:
  type: aws_secrets_manager
  region: us-east-1
  prefix: cma-server/prod/
```

Watch the `project` value: it must be the project ID, and the project number is the wrong thing to enter. Neither example has a login field, because the server authenticates to AWS and to Google Cloud as it does for inference.